A paint manufacturer's color finder takes a shopper's description of a room and has Claude answer with shade codes, which the site turns into swatches. The company already manages its own key for Claude Platform, and the developer is about to pick a model for the finder without thinking about that setup.

The two decisions are connected. The finder relies on structured outputs, which have Claude return values that the site's code looks up, as the guardrail that helps keep the offering non-promptable. That classification needs limits that the product enforces. A customer-managed key turns off or changes some features, and those include structured outputs with some models.

Before depending on this guardrail, the developer should check what the customer-managed key turns off or changes, and confirm how that affects structured outputs for the chosen model.